Retrieve API Key and List API Keys are two Claude Platform Admin API endpoints that organization admins can call when they automate key management. The Admin API reference lists them along with other key endpoints. Neither one exposes a complete secret: for each key, the response carries only a partly hidden hint of it. The credentials that these endpoints accept are described under Admin API authentication.